# Decision guide: steering Claude's output without a prefill

A prefill is a developer-written `assistant` message placed last in a Claude Messages API request. Only Claude 4.5 and earlier models accept one. For any other model, end `messages` with a `user` message and pick a tool by answering two questions.

**What should the response look like?**

| Goal | Approach |
| --- | --- |
| JSON that follows a schema | Structured outputs, which make the response follow the schema |
| A value from a fixed set of options | An `enum` in the structured outputs schema, which limits the value, apart from capitalization on Claude 5.5 and earlier models |
| Some other format | A description of the format in the system prompt |
| No preamble | A request in the system prompt for a direct answer |

The last two rows rely on instructions. A prefill fixes how a response starts, and a system prompt instruction carries no such guarantee, so the application should check the response text in code.

**When should a system instruction begin to apply?**

If it holds from the first turn, it belongs in the request's top-level `system` field. The Ruby SDK calls this field `system_`, and the C# and Go SDKs call it `System`.

If the need appears partway through a conversation, use a mid-conversation system message on a model that supports it. This is an entry in `messages` with `"role": "system"`, added right after a user turn and left in place in later requests. It carries the same authority as the top-level field. Adding it also leaves the prompt cache valid for the content that comes before it.